**Malformed `anthropic-user-profile-id` header on Claude Models on Google Cloud (Google managed): ignored or rejected?**

Rejected. When the user profile ID on a request is malformed, Claude Models on Google Cloud (Google managed) responds with a `400` error. On this platform the ID travels in the `anthropic-user-profile-id` header rather than in the request body; with an SDK client such as `AnthropicVertex`, you pass the ID in the user profile argument and the client sends the header for you.

The check has a limit. A request that succeeds hasn't proven that its ID matches one of your user profiles, so send only IDs of profiles you created, from Google Cloud projects you linked.